The organization's library in Claude holds skills and plugins that members built and then published. Once a skill or plugin is in the library, everyone in the organization can find it and use it. According to Anthropic's changelog on claude.com, a member publishes to the library with no git required.